**"Input should be a valid string" when I send `fallback_credit_token` as an object**

*I've shipped plenty of Claude API integrations, but this one puzzles me. I switched the fallback credit token on my refusal retry from a string to the object form, and now validation complains about the type.*

Your request is missing the beta. The object form of `fallback_credit_token`, the field that claims the cache credit when you retry a refused request on another model, needs `fallback-credit-2026-07-01`. Without it, you get this 400 `invalid_request_error`:

```text
fallback_credit_token: Input should be a valid string
```

Either add `fallback-credit-2026-07-01` to the `anthropic-beta` header or go back to sending the token as a string. Keep the betas the same on the refused request and the retry, because a beta on only one of them can fail the match.